**Q: Could someone lay out the App Attest setup for the Claude API from start to finish? I keep bouncing between Xcode and the Console.**

You need your Apple Developer Team ID and the admin role in your Claude Console organization. Then work in this order:

1. In Xcode, open **Signing & Capabilities** and add the **App Attest** capability to your app target.
2. At `platform.claude.com/keys/app-integrations`, click **Create app integration** and enter a name, the workspace to bill, your Team ID and your bundle IDs.
3. Open the integration's **Overview** tab and copy the client ID (`clid_...`).
4. Pass that ID to `.appAttest(clientID:)` in your app.

Step 4 uses the Claude for Foundation Models Swift package, a beta that requires the OS 27 betas.